# Questions and answers: the MCP Apps skills for coding agents

**What are the MCP Apps skills for?**
They guide an AI coding agent through developing an MCP App, which is interactive UI that an MCP server renders inside a Claude conversation. The skills are published in the modelcontextprotocol/ext-apps repository, in the `plugins/mcp-apps` folder.

**Do they require Claude Code?**
No. Any agent that supports the Agent Skills standard can use them, and Claude Code is among those agents.

**How are they installed in Claude Code?**
Add the marketplace first, then install the plugin from it:

```text
/plugin marketplace add modelcontextprotocol/ext-apps
/plugin install mcp-apps@mcp-apps
```

**What should I ask for afterward?**
Once the plugin is in place, tell the agent to "Create an MCP App" or to "Add a UI to my MCP tool".

**Can the skills handle an app written for the OpenAI Apps SDK?**
Yes. A request such as "Migrate from OpenAI Apps SDK" has the agent move the app to the MCP Apps SDK.

**Is there anything to check when migrating?**
Look at entry points, the capability that lets people open an app from Claude's **Artifacts** page without asking Claude for it. If your tools already declare global entry points under the `openai/ui` key, read "Mark a tool as a global entry point" to learn what else each tool needs in Claude. Entry points require a connector backed by a remote server and are not available in every organization. For a directory connector they work only under a Verified listing, so people who install from a Community listing don't get them.